An ID that does not belong to any of the organization's workspaces finds no Anthropic telemetry destination, including destinations with `workspaces.type` set to `all`. For a workspace that does belong to the organization, coverage holds when the destination's type is `all`, when the workspace appears in the `include` list, or when it is absent from the `exclude` list. These are the matching rules for the `workspace_ids` argument of the Anthropic Terraform provider's `anthropic_beta_telemetry_destinations` data source.